For months, an agent has summarized the public bug reports of an open-source knitting-pattern editor. Now the maintainer wants it to propose fixes as pull requests, and she wonders whether its current credential stretches that far. The alternative on hand is her all-access personal token.

The scopes that Claude Managed Agents (beta) needs from a GitHub token depend on the action. Reading or creating issues takes `public_repo`, or `repo` when the repository is private. Creating pull requests takes `repo`, and so does cloning a private repository. Her `public_repo` token covers the issue work, while the new job requires `repo`.

The all-access token is the wrong substitute. The right choice is a fine-grained personal access token carrying only the minimum required permissions, and tokens with broad access to a GitHub account should be avoided.